**Design note: history handling for a tool-using agent on the Claude Messages API**

*Scope.* The agent runs long tasks with tools and uses adaptive thinking, where Claude reasons in thinking blocks before it answers and can think again after each tool result.

*Decision 1: store thinking blocks verbatim.* They must accompany tool results when those are returned to the API. We send every block back unmodified, and we don't drop the ones whose text is empty.

*Decision 2: treat history as append-only.* Altering earlier messages, the tool definitions, or the system prompt can make subsequent thinking blocks invalid. We avoid such edits mid-conversation unless the rules for preserved thinking list them as safe.

*Decision 3: let Claude choose its tools and its opening words.* A forced tool call conflicts with thinking, and so does a prefill, meaning text we supply as the start of Claude's reply. Either one skips thinking or produces an error, so the agent uses neither.

*Decision 4: hold the thinking type constant.* Cached messages miss the prompt cache when the thinking type differs between requests. One type is used for the whole conversation.

*Decision 5: manage context with thinking block clearing.* Past thinking blocks stay in the conversation and count as input, which matters over many turns. Clearing recovers that space.

*Decision 6: show progress updates in the interface.* Between tool calls, Claude writes short notes on its findings and next step. We render them as a status line and leave the reasoning hidden.